Amara is launching a line of hot sauces and wants a three-month roadmap based on her actual audience and past activity. She is equally firm that nothing in her ActiveCampaign account should be sent or changed while she is still thinking.

The ActiveCampaign plugin for Claude includes `marketing-planner`, which creates multi-step marketing plans grounded in real ActiveCampaign account data. The plan types named in the plugin listing are 30/60/90-day plans, quarterly calendars and launch plans. A 30/60/90-day plan or a launch plan matches what Amara has in mind.

Her second condition is met by how `marketing-planner` is limited. The listing states: "Read-only — produces plans, doesn't execute." She receives a plan, and `marketing-planner` does not carry out any of its steps.